**Finished checking our customers against Anthropic's ZDR criteria. Next?**

Two jobs remain. First, separate the traffic of eligible customers from your other traffic. Second, after you create user profiles, mark the eligible customers. Marking depends on those profiles: every end customer (Anthropic's term for a customer of your platform) that you mark needs a user profile, so create any that are missing. Both jobs belong to the steps you complete before offering an end customer zero data retention (ZDR) on the models the check covers, unless Anthropic gave you a later date for a specific model. Customers who aren't eligible must get standard data retention on those models.